Map, dictionary, and record types are a poor fit inside a schema for Claude API structured outputs, the feature that makes Claude's response follow a schema. Such a type describes an open set of entries and lists no keys for Claude to fill. Each object in the schema should therefore spell out every one of its keys. For contact data, that means declaring `name`, `email`, `plan_interest`, and `demo_requested` individually instead of one dictionary of strings.